**Q: I've always uploaded a CSV export from HubSpot to Claude. Isn't that the same as using the connector?**

No, the difference is how current the data stays. A CSV file uploaded to Claude is a static snapshot: it holds the numbers from the moment you exported it. A connector, which links Claude.ai to a tool such as HubSpot, lets Claude access the current data in that tool. With the HubSpot connector enabled, you can say "Pull the latest Q4 data from HubSpot and regenerate the report" whenever you need an update. Claude then builds the report on the newest numbers, and you don't export anything again.